A fully managed, open observability platform for Claude traces is available in Grafana Cloud. For observability built on open source, the partner to look at is Elastic. A third observability platform on Anthropic's partner list is Honeycomb. Any of them can take OpenTelemetry traces, meaning whole-request records composed of steps called spans, from the Claude API or the Anthropic SDK, because each accepts the OpenTelemetry Protocol (OTLP).